**$10 and $50 per million tokens: the fast mode price for Claude Opus 5**

Ten dollars per million input tokens and fifty dollars per million output tokens are the rates that Anthropic set for one research preview on the Claude API. At those rates, one million input tokens plus one million output tokens would cost $60. The offering that carries this pricing is fast mode running on Claude Opus 5, which Anthropic's changelog lists with research preview status.